**Deploying the claude-quickstarts Vercel demo**

The Vercel self-hosted sandbox demo in Anthropic's claude-quickstarts repository is deployed from its `vercel/` directory. After installing dependencies and linking the project, three environment variables are added, and then the project goes to production. `ANTHROPIC_WEBHOOK_SECRET` can be any placeholder at this stage.

```sh
cd vercel
npm install
vercel link
vercel env add ANTHROPIC_ENVIRONMENT_ID     # the env_... ID from the setup step
vercel env add ANTHROPIC_ENVIRONMENT_KEY
vercel env add ANTHROPIC_WEBHOOK_SECRET     # any placeholder for now
vercel deploy --prod                        # prints https://<project>.vercel.app
```